Hermoso SEO & AI Search, a Claude marketplace plugin for getting a website found in search engines and named in AI answers, puts an approval step in front of its actions. Its listing states: "Every publish and change is previewed and runs only after you approve it." Two conditions follow from that claim. The user is shown a preview of each publish or change, and the action does not run until the user has approved it.